**Looking at traces of my Claude agent, nearly all the reasoning sits in request one. I'd heard high effort spreads it across every step. Does it?**

It doesn't guarantee that. In a tool loop on the Claude API, the first request after user input typically holds most of the reasoning, so your traces match the usual pattern. A later request whose only job is to process tool results can skip thinking altogether, and this holds at any effort level, `xhigh` and `max` included. With adaptive thinking, Claude thinks after a tool result when that result calls for it, and the need is determined separately for each request. A follow-up response with no `thinking` block is therefore normal, even at the effort levels you were counting on.